Live data and context can be brought straight into a deck or spreadsheet with no switching between apps, according to Anthropic. The means is Claude's connectors, its links to tools a user already has: Google Drive and Gmail are named, along with dozens of other enterprise tools. Anthropic treats this subject under the heading "How to connect Claude to the tools you already use" in its on-demand webinar "Best Practices: Claude for Excel and Claude for PowerPoint."